The owner of a small accounting software shop noticed that the server certificate on his Claude Enterprise MCP tunnel hadn't renewed. The stack runs on Docker Compose, and the setup component issues the certificate.

He can trigger the renewal by hand on the first host, from the install's deployment directory:

```bash
docker compose run --rm -T setup renew-cert --output=dir:/data --renew-before=720h
```

The log tells him what happened. `certificate renewal completed successfully` means the renewal worked. `not yet due for renewal; skipping` appears when the certificate has more than 30 days left. A renewal run on Helm logs the same two messages, so a colleague reading a cluster's renewal Job log looks for identical text.